The dsar-response skill in Anthropic's privacy-legal plugin begins its workflow by identifying which right the data subject is invoking. Its common categories are access (a copy of the data plus information about processing), deletion or erasure (subject to exemptions), portability (data in machine-readable format), correction or rectification (fixing inaccurate data), objection (stopping a particular processing, often marketing), restriction (pausing processing pending a dispute), and regime-specific opt-outs of sale/share or automated decision-making.